A chief privacy officer has read the list of gaps and the plan to close them. Now he must decide what happens this afternoon, and he wants clear choices rather than a decision made for him.

The privacy-legal plugin's reg-gap-analysis skill, from Anthropic's claude-for-legal repository, ends with a next-steps decision tree, a short set of branches for what to do next. Its form follows the `## Outputs` section of the plugin's CLAUDE.md configuration file.

There are five default branches: draft the X, escalate, get more facts, watch and wait, and something else. The skill treats them as a starting point and not a lock-in, so it tells Claude to customize the options to what the analysis just produced. The division of labor is stated in one line: "The tree is the output; the lawyer picks."